**The Admin API does not create API keys**

The Admin API manages an organization's members, workspaces, invites, and API keys through code, yet its handling of keys has a firm limit: it cannot create them. Every new API key is made in the Claude Console at platform.claude.com. Once a key exists, the Admin API can work with it by reading it, renaming it, or changing its status.